**The server API key in self-hosted Claude Managed Agents**

The server API key is the one shared key that a self-hosted Claude Managed Agents server accepts by default. Enabling single sign-on doesn't retire it: the key continues to work as an administrator credential. What single sign-on adds is a second way in. A person or a service can present a token from your OpenID Connect (OIDC) identity provider, and the server reads the groups in that token to decide which role the caller gets.